**Q: Our Entra SSO login succeeds and the user shows as provisioned, so why doesn't Claude give them their seat?**

Claude links a single sign-on (SSO) login to a provisioned seat by email address, which is its primary identifier, and the two strings have to match exactly. In Microsoft Entra ID, SCIM provisioning (the sync that creates accounts) and SSO authentication are set up in separate places, and each can read email from a different user attribute. If SCIM sends one attribute's value while SSO sends another's, Claude can't pair the login with the seat, and access is blocked. A subtle difference is enough to cause this. The problem affects Enterprise plans and Console organizations that use SCIM provisioning.